A Claude Enterprise admin who wants one custom role held to a lower effort level on a particular model, while another role may go higher, can set a maximum for each role and model. Members need Claude Code v2.1.195 or newer for this to work. The maximums arrive alongside the organization's model restrictions, so they cover just the sessions those restrictions cover: Anthropic API sessions and LLM gateway deployments. These role-by-role, model-by-model maximums are called organization effort limits.